**Verifiers get the same resume and failure handling as workers**

A verifier that raises an exception does not stop the fan-out in Anthropic's Python orchestration mode example for the Claude API; a failure string naming the exception type and message takes the place of its verdict. A verifier that finished is recorded in the prompt-keyed journal, so a rerun with an identical prompt reuses the result. The journal deduplicates across runs, not inside one wave. Subtask agents behave identically because both kinds pass through one function, `run_one`.

```python
return journaled(prompt, lambda: run_subagent(model, prompt))
# on any exception:
return f"(subagent failed: {type(error).__name__}: {error})"
```